**A deploy call that arrives while tests are still running**

An application can receive a call to its deploy tool while the check meant to precede the deploy is unfinished. The same ordering is possible for a refund or payment whose approval is pending. A model such as `claude-opus-5-6` isn't paused by a slow call whose result will be sent later: it continues with other work, and that work can include the risky step. The cause is the design of async tools on the Claude Messages API, so the developer's code should hold the step back.